`getUser` resolves the caller in the Chat SDK × Claude Managed Agents quickstart, and its production notes call it the only thing between the public internet and the API budget. For production, the demo version should be replaced with a real session lookup that returns `null` for anonymous requests. `/api/chat` returns 401 when `getUser` returns `null` or throws; the shipped demo never does this, so a 401 appears only once real auth is wired in. Spend should be gated even behind auth, by checking the resolved user ID against an allowlist in `getUser` or rate-limiting per thread in the message handler.